"We subscribed months ago, so why do calls from the new project fail?" asks a developer at a ski-resort booking company. The snow-report summarizer works, but a second Google Cloud project, just created for the lessons team, gets nowhere with Claude Models on Google Cloud (Anthropic managed).

The new project still needs setting up, because every Google Cloud project has an Anthropic organization of its own. Setup is repeated per additional project from step 2 onward; step 1 is the Marketplace subscription. Step 2 enables two services, once per project. Calls fail without `claude.googleapis.com`, which serves the API, and the other service attributes the project's usage to the subscription.

```bash
gcloud services enable claude.googleapis.com \
  anthropic-managed-claude.cloudpartnerservices.goog \
  --project=my-project-id
```

The developer substitutes the new project's ID, then continues with step 3, setting up the Anthropic organization, which starts with **Activate** on the Claude page in the Google Cloud console.